**Matching Claude-written pull requests also matches human-written ones**

A Claude Approvals policy that tries to single out pull requests written with Claude can end up matching work done without Claude. The cause is the `ALL pr/authors` form. The person who opened the pull request is one of its authors, so a list containing `bot:claude` must also cover that person and any other account in `pr/authors`:

```yaml
if: "ALL pr/authors = [bot:claude, acme/payments]"
```

With this condition in `.claude/approvals.yml`, a pull request that members of `acme/payments` wrote entirely on their own matches as well.